**Can every Rhizome AI account search Japan's PMDA and China's NMPA? I figured those were included for everyone.**

Rhizome AI's Claude Marketplace listing ties those to Enterprise accounts. It says, "Enterprise accounts can also search 50+ more databases, all translated to English," and Japan's PMDA and China's NMPA/CDE are in that additional group. South Korea's MFDS, Brazil's ANVISA and Taiwan's TFDA/CDE are there as well. The main datasets, listed without an Enterprise condition, cover authorities such as the FDA, the EMA and EU, the UK MHRA, Health Canada, Swissmedic, the TGA and Germany's BfArM/PEI. According to Rhizome, all of the additional Enterprise databases are translated to English.